**Code review: the `chat()` method of `InstantCompactingChatSession`**

This method comes from the Claude Cookbook recipe "Session memory compaction". It uses the Anthropic Python SDK with `MODEL = "claude-sonnet-4-6"` and `client = anthropic.Anthropic()`. The class maintains a session memory, a summary of the conversation that is built in the background.

```python
if self.current_context_window_tokens + estimate_tokens(user_message) >= self.context_limit:
    self.compact()

self.messages.append({"role": "user", "content": user_message})

response = client.messages.create(
    model=MODEL,
    max_tokens=3500,
    system=self.system_message,
    messages=add_cache_control(self.messages),
)
assistant_message = response.content[0].text
self.messages.append({"role": "assistant", "content": assistant_message})
```

**The order of the first two statements matters.** The limit check runs before the new user message joins the history, and it counts that message through the `estimate_tokens` helper. `context_limit`, 12000 by default in the demo, marks where the conversation gets compacted so that it stays within model limits.

**`compact()` is quick here.** A reviewer used to traditional compaction might expect a long pause at this line, since that approach keeps the user waiting while Claude summarizes. The recipe's example took over 40 seconds. In this class the summary has already been created when a hard limit is reached or the user triggers a compaction, so the call just swaps it in. That difference is the reason to prefer the instant pattern.

**The request is set up for prompt caching.** `add_cache_control` is a helper in the recipe that places `cache_control` on the last user message. It also converts all messages to list format, because caching needs the message prefix structure to be identical between requests.

**The reply is stored as plain text.** The method takes `response.content[0].text` and appends it with the `assistant` role, and each reply is capped at `max_tokens=3500`.